**Decision guide: choosing a spend limit on Claude Models on Google Cloud (Anthropic managed)**

A spend limit is a ceiling you set yourself, below the monthly spend cap that comes with your usage tier. On Claude Models on Google Cloud (Anthropic managed), you view the cap and set limits in the Claude Console at `platform.claude.com/spending/spend-limits`. Any limit requires at least one recipient for spend limit emails, and the Console prompts for one if none exists yet.

Pick the limit by asking whose spend should be restricted.

| Goal | What to do | Caveat |
|---|---|---|
| Restrict the whole organization | Set **Monthly spend limit** | Until set, it displays the tier's cap, or **No limit set** when the tier has no cap |
| Restrict one workspace | Set a limit on that workspace | The Default Workspace can't have one |
| Restrict one team | Give the team a Google Cloud project of its own and set a limit on that project's Anthropic organization | A workspace limit alone doesn't contain the team |

The third row trips people up. IAM roles granted on a Google Cloud project let their holders use every workspace in that project. A team whose workspace has hit its limit still has access to the other workspaces, so only a separate project with its own organization limit bounds the team's total.

Whichever limit you choose, requests return the spend limit error once it is reached. The count toward the limit uses list prices, before any discount, so choose the figure in list-price terms even if your organization has a discount.